A news-briefing bot on the Claude API caches its long editorial instructions with a single `cache_control` marker and lets the model search the web. Its developer notices extra tokens being written to the cache, at a place in the conversation she never marked, and starts hunting for a bug.

There is no bug here. When a request already uses prompt caching, server tools such as web search automatically insert a cache write after the tool results. That write has a 5-minute lifetime. It is expected behavior and does not invalidate anything already cached.

She can look at `usage.cache_creation`, which divides `cache_creation_input_tokens` by TTL. Five-minute writes are counted in `ephemeral_5m_input_tokens`, separately from `ephemeral_1h_input_tokens`. A true invalidation has another symptom: `cache_read_input_tokens` collapses, often to zero.